**Columns for a table of Claude Tag domain entry events**

*Designing a table to store these rule events. Which descriptive fields should get columns?*

A Claude Tag rule event in the Activity Feed describes a domain entry with these fields:

* `hosts`: the entry's hosts
* `ports` and `methods`: empty when the entry matches all of them
* `hosts_truncated` and `ports_truncated`: `true` when a long list was cut
* `path_pattern_count`: how many path patterns the entry has
* `action`: `allow`, `deny`, or `require_approval`

Store `rule_id` too, since it links an event to the previous one for the same rule. If your organization uses a customer-managed encryption key or couldn't be checked for one, fields such as `hosts` and `methods` arrive empty regardless. The Claude Tag API is in beta for Claude Enterprise organizations only.